**Before the email goes out, is the call still open?**

Sending an email can't be reversed, and the call that requested it may be closed by then. With async tools in Claude Managed Agents, the server can close a call before you answer, without stopping your code. Check twice: never start a call that has a result or belongs to a terminated thread, and recheck just before sending. Don't assume event order for subagents, since the copied error result on the primary thread's stream sometimes precedes the call. The signals to track are result events such as `user.custom_tool_result`, plus `session.thread_status_terminated`.